A ferry operator's analyst asks which crossings ran fullest last month. The app displays "I'll query the bookings" and then nothing more. The developer suspects that the script crashed partway.

It is paused. In programmatic tool calling on the Claude API (here `claude-opus-5-6` with code execution `code_execution_20260120` or later), execution stops when Claude's code reaches the developer's tool. The response has `"stop_reason": "tool_use"` and a `container` object. Its `content` shows the script and the pending call together (abridged):

```json
[
  {"type": "server_tool_use", "id": "srvtoolu_abc123", "name": "code_execution",
   "input": {"code": "..."}},
  {"type": "tool_use", "id": "toolu_def456", "name": "query_database",
   "input": {"sql": "<sql>"},
   "caller": {"type": "code_execution_20260120", "tool_id": "srvtoolu_abc123"}}
]
```

The script sits in `input.code`. The app runs the query and sends the result back with the conversation history, the container ID and the same `tools` array.